**Q: How do I make Claude Code quit using my named profile or federation variables? Do I have to clear every one of them?**

For a named Anthropic profile, unset `ANTHROPIC_PROFILE`. For Workload Identity Federation, unsetting either `ANTHROPIC_FEDERATION_RULE_ID` or `ANTHROPIC_ORGANIZATION_ID` is enough, since Claude Code needs both. Do it in the shell you launch Claude Code from:

```bash
unset ANTHROPIC_PROFILE
```

The shell isn't the only place to look. Delete the same variable anywhere else you defined it, such as `~/.zshrc` or `~/.claude/settings.json`. If your goal is to use your claude.ai account, restart Claude Code afterward, run `/login`, and confirm that `/status` no longer has a `Profile` row.